# When "run it again" stops being the right answer

Exit status `3` from `axt-verify`, Anthropic's verifier for the Access Transparency transparency log (beta), means the check could not complete. The normal response is another attempt, and `run` loses nothing, since verified work is already in the state file. Typical causes are network errors, rate limits or server errors that persisted through the retries, an unexpected response, or a failed write to the state or `--save` file. Each kind of waiting has a limit, though.

| Situation | Keep waiting while | Escalate when |
|---|---|---|
| All log endpoints return `404`, exit `3` | Anthropic has recorded no Access Transparency event yet, so the log does not exist | `404` continues more than a few days after the Activity Feed first shows such an event, whether or not it has `transparency_log_leaf_index` |
| Exit `3` after an earlier successful run | It clears on a rerun | It persists |
| Event pending in `run` (index beyond the latest checkpoint) | Under 24 hours since first seen | At 24 hours, when the tool fails it with exit `1` |
| Inclusion proof unavailable for a served event | The event is fresh | It is still unavailable a day later |
| Event not yet covered in `events FILE`, exit `3` | It has appeared on one run | It appears on two runs at least a day apart |

The last row applies only if no published checkpoint (the log's signed commitment to its entries) covered the index during the wait. One similar-looking case allows no waiting. If the latest checkpoint already covered the index when `events FILE` started and no inclusion proof arrived before the wait ended, the result is exit status `1`, a verification failure.